Kwame is retaking the bar and wants one session that covers both general rules and New York rules. His concern is losing track of which rule a given question expects, and wasting effort on subjects he already knows.

The `bar-prep-questions` skill in the law-student plugin of Anthropic's claude-for-legal repository sets three requirements for the questions. It tells Claude to scope them to subjects tested on the student's exam, to weight them toward the student's weak subjects, and, when a session is mixed, to label each question by rule body, meaning the set of rules that governs it. The labels look like this:

```
[UBE/majority]
[CA-specific]
[NY-specific]
```

UBE stands for Uniform Bar Exam. In Kwame's mixed session, a question marked `[NY-specific]` calls for the New York rule, and one marked `[UBE/majority]` calls for the majority rule.